**My job calls Claude every three hours with the same big prompt. Which cache TTL covers that?**

*I was hoping one of the prompt caching settings would carry the entry over from one run to the next.*

Neither one does. Claude prompt caching has a 5-minute TTL (time to live) and a 1-hour TTL, and when requests sharing a prefix start more than an hour apart, both kinds of entry have expired by the time the next request arrives.

You have two options. You can re-warm the cache on a schedule, known as pre-warming, so that the prefix is cached when the real request needs it. Or you can accept the cold miss on each run. Paying the 2× write price for the 1-hour TTL won't by itself bridge a three-hour gap.